**Q: Debugging a Claude Managed Agents session created with `async_tools={"type": "enabled"}`. A colleague says the agent runs scripts now. Which event type carries the script so I can log it?**

None does. With async tools on, the agent calls its tools by writing scripts, and those scripts execute on Anthropic's servers, not in your client. The script never appears in any event of the session. What you can log is the calls: every tool call that runs still produces the events it normally would, such as `agent.custom_tool_use` for a custom tool, meaning one that your own code executes. Build your logging around those per-call events. This describes only sessions that had async tools at creation, since no session update can switch the setting on or off.